An engineering director is planning next quarter and worries that changing the AI model behind a feature will take up weeks of her team's time. She wants to know how long the move took at another company.

Vanta, which uses Claude to generate instructions for fixing failed compliance tests, counted implementation speed as a critical factor in its choice. Iccha Sethi, VP of Engineering at Vanta, said: "Switching to Claude was easy. It took us less than a week to complete the process—from evaluation and testing to implementation—and the transition was seamless." That period of under a week covered all three stages Sethi named. Vanta's Claude case study also reports that, with Claude, the company accelerated its implementation timeframe from weeks to just a few days. Both statements describe Vanta's own experience.